**Our backend and design teams need different Claude Code plugins. Can one marketplace show each team only its own set?**

One marketplace can't do that. A Claude Code marketplace is a catalog defined by `marketplace.json`, and its plugin entries have no audience field. Anyone who adds the marketplace sees every entry in the catalog.

The workaround is to host a separate marketplace for each audience and give each team the add command for its own. With two GitHub repositories, for example, backend engineers would run the first line in a Claude Code session and designers the second:

```
/plugin marketplace add your-org/backend-marketplace
/plugin marketplace add your-org/design-marketplace
```